**Recipe: add a new rule to a running Claude conversation (C#)**

*What you get:* a second Claude API request that carries the whole history plus one fresh instruction, built with the Anthropic C# SDK.

*Ingredients:* one `List<MessageParam>` that grows between calls, one system prompt held in a variable, and a `SystemMessageParam`, which is the message type for a system instruction given mid-conversation.

```csharp
using System.Collections.Generic;
using System.Linq;
using Anthropic;
using Anthropic.Models.Messages;

AnthropicClient client = new();
string systemPrompt = "You are a travel planner.";

List<MessageParam> messages = [new UserMessageParam { Content = "Plan two days in Lisbon." }];
var first = await client.Messages.Create(new MessageCreateParams
{
    Model = "claude-opus-5-6", MaxTokens = 1024, System = systemPrompt, Messages = messages,
});

messages.Add(new AssistantMessageParam { Content = first.Content.Select(b => new ContentBlockParam(b.Json)).ToList() });
messages.Add(new UserMessageParam { Content = "Add a third day." });
messages.Add(new SystemMessageParam { Content = "From now on, list walking times." });

var second = await client.Messages.Create(new MessageCreateParams
{
    Model = "claude-opus-5-6", MaxTokens = 1024, System = systemPrompt, Messages = messages,
});
```

*Method:*

1. Seed the list with the opening user message and send it.
2. Store the reply as history. Each block `b` in `first.Content` is a response block, and `new ContentBlockParam(b.Json)` converts it into a block that a request can carry.
3. Append the user's next message.
4. Append the `SystemMessageParam` immediately after that user message. Here it closes the list; the other permitted arrangement has an assistant turn following it.
5. Send the same list as `Messages` again.

*Leave alone:* the top-level `System` value. The new rule lives only in `Messages`, and sharing one `systemPrompt` variable between the two requests keeps `System` identical in both.